**Questions and answers: drawing a floor view without keeping the drawing**

*Does Anthropic's claude-for-manufacturing plugin keep a plant's floor plan file?*
No. Only what was read from the drawing is stored. That record, the floor layout, sits inside the plant profile as one section per site and moves with the profile on the plant setup page, which every skill brings in by way of `plant_setup.py find`.

*What trace of the original file remains?*
The `Drawing` header line, which exists for provenance only. It notes the file name, the sha256 cut to its first 12 characters, the date received, machines read, unlabeled shapes, and whether the legend was used, as yes or no.

*How does the schematic keep the plan's proportions?*
Through the `Aspect` line, the drawing's width divided by its height. The schematic preserves this number whatever width it is drawn at.

*How are areas of the floor recorded?*
The `Zones` line lists them, separated by `;`. A box is the basic form, and outline points are an optional addition for an irregular zone:

```
Name (x,y,w,h)
Name (x,y,w,h) [x1,y1 x2,y2 ...]
```

*How are machines positioned?*
One pipe table holds them, with a row for each labelled shape on the drawing. Its required columns are `Label`, `Asset`, `Asset name`, `Box`, `Zone`, `Read`, `Status` and `Confirmed at`. Positions run from 0 to 1 across the drawing, measured from the top left, and `Box` is written `x,y,w,h`, for example `0.07,0.16,0.16,0.22`.

*Does every shape on the plan become a row?*
No. An unlabeled shape that the person said is not a machine gets no row.